**Design note: what a primary-stream monitor sees and controls under `auto` (Claude Managed Agents)**

Our service runs Claude Managed Agents multiagent sessions (beta, `managed-agents-2026-04-01`). A coordinator agent delegates to subagents, and each agent runs in its own thread, a context-isolated event stream. Some tools use the `auto` permission, under which the server decides on a call and pauses for our approval when it reaches no determination. This note records two design decisions.

*Decision 1: state intent on the primary thread.* The server treats exactly two things as our intent: the text of the `user.message` events we send on the primary thread, and the description in a `user.define_outcome` event. Anything we want weighed as our wishes goes in one of those. We cannot rely on the coordinator to relay it, because its messages to a subagent do not count, and our client posts no messages in subagent threads at all.

This is not an isolation guarantee. The server can still read other text in the session, including text in a subagent's thread, and that text can sway a decision, even toward allowing a call.

*Decision 2: read subagent streams when we need to see denials.* Calls that pause for approval are cross-posted to the primary thread with a `session_thread_id`, so the session stream covers everything we must answer. Denials behave differently. When the server denies a subagent's call under `auto`, nothing is cross-posted: the tool event and its error result exist only on that subagent's thread stream. The subagent also keeps running, so no halt signals the denial. A denial count built from the primary stream alone would miss every denied subagent call, so the monitor reads those from each subagent's own stream.